**Q: I'm new to Anthropic's Small Business plugin. How does it avoid sending me to a skill that won't work with the tools I've hooked up?**

The plugin's router, the `smb-router` skill, consults a reference file called the connector map (`connector-map.md`), kept in the GitHub repository anthropics/knowledge-work-plugins. For each skill, the map records three things: which connectors are required, which are optional, and what the skill does with no connectors at all, known as its zero-connector fallback. The router reads this so that it does not recommend something that would partially fail, and so that it can offer the fallback path instead. If you want help planning inventory but have no storefront connected, for example, the fallback listed for `inventory-planner` is a sales and stock CSV.